To build exec slides, Claude Cowork draws on the variance workbook, last quarter's deck and a list of known one-timers, meaning non-recurring items, and it needs somewhere to save the .pptx it produces. One location serves both purposes. Collect the files in a single folder and point Cowork at it; Cowork reads from it and writes the deck back to it. That location is the working folder.